The `/plugin-dev:create-plugin` workflow in Anthropic's plugin-dev plugin sets quality standards that every plugin component must meet. Each component follows plugin-dev's patterns, uses correct naming conventions, includes working examples and is properly documented. It is also validated with utilities and tested in Claude Code. Skills and agents must additionally have strong trigger conditions.